Everything on Jonas's checklist looks right: a current native build of Claude Code, Claude Opus 5.5, a terminal session, and the environment variable set. Claude still makes tool calls one by one. His setup has one customization, an API key helper, and he connects directly to Anthropic.

That setting is a known blocker for Code Mode, the experimental feature in which Claude writes JavaScript that makes several tool calls in one step. Beyond its version, account, model, and surface requirements, Code Mode can't start while certain settings are on, and an API key helper on a direct connection to Anthropic is one of them. It is not the only such setting, so other customizations deserve a look too. Jonas knows Code Mode has started when this line appears near the top of the session:

```text
Code Mode (experimental) is on · this session can be resumed only with Code Mode on
```